**Q: I have two specialist agents in Claude Managed Agents and want a third to boss them around. I assume I have to write my own "spawn" and "delegate" tools for it?**

No custom tools are needed. Create the third agent as a coordinator by passing a `multiagent` roster, the list of agents it can delegate to, to `client.beta.agents.create`. The spawn and delegation tools are injected automatically from that roster. In this Python example, `standards_researcher` and `lesson_writer` are agents created earlier, and the call carries the Managed Agents beta header:

```python
coordinator = client.beta.agents.create(
    name="unit_planner",
    model={"id": "claude-sonnet-5-5"},
    system="You plan one-week teaching units.",
    tools=[{"type": "agent_toolset_20260401"}],
    multiagent={
        "type": "coordinator",
        "agents": [standards_researcher.id, lesson_writer.id],
    },
    betas=["managed-agents-2026-04-01"],
)
```